How long do risk reviews of agent sessions last in self-hosted Claude Managed Agents? Indefinitely, unless you say otherwise. They live in your own database, have no expiry, and remain after the session itself is deleted. To have them removed after some time, along with past checks, choose an age and apply the change. Removal is irreversible and starts roughly a minute later, and switching risk detection off doesn't halt it. The setting that holds the age is `risk_detection.retention_age`, which is empty by default.